Results from `doctor`, the command that diagnoses a Claude Enterprise MCP tunnel client that never connects, each map to a fix. A failed DNS or TCP check means comparing your firewall rules with the outbound connections of the tunnel stack. An error message, whether it appears in the command's output or in the tunnel client's log, should be looked up among the tunnel client errors.